Thomson Reuters holds a professional knowledge base built by 3,000+ subject matter experts and drawn from over 150 years of authoritative content. Anthropic's case study reports that the company uses Claude to power AI features that deliver this expertise to users across all domains. Thomson Reuters had been looking for an AI solution that would make the knowledge more accessible while meeting strict requirements for accuracy and reliability.